Suppose an account is stored as `ana.lee@example.com` and a new user's ID token carries `analee+work@example.com` in its `email` claim. Under the account-linking rules of the Sign in with Claude beta, these are different addresses, so the stored account must not be touched. Dots and `+` suffixes are never stripped, and the whole strings have to match. The only normalization permitted is turning A through Z into lowercase on both sides, so `Ana.Lee@example.com` would match the stored address. Built-in case functions are unsuitable for this email comparison because they might also alter letters outside A to Z.